**Our plugin includes an MCP server, but it never comes up for members. We're on Claude for Government. Where do I look?**

Claude Desktop supports both kinds of server that a plugin can declare: it can start a local MCP server on the member's own machine, or it can connect to a remote MCP server. So a plugin delivered through the Claude for Government **Plugins** card can bring its own server in either form.

When the server fails to start or fails to connect, review three settings:

- **Let members add their own connectors**
- **Member-added connectors**
- **Blocked connectors**

The same three apply whether the failing server is local or remote.